A firm hands contractors lightweight laptops and expects all building to happen on bigger remote machines. Contractors still start Claude Code on the laptops out of habit, and the help desk fields complaints about slow builds.

The managed setting `disableDesktopLocalSessions` turns off Claude Desktop Code sessions that run on the device. SSH sessions to other hosts and cloud sessions remain available.

```json
{
  "disableDesktopLocalSessions": true
}
```

The value is the JSON boolean `true`. The key is read from managed settings only and requires Claude Desktop v1.37937.0 or later. An organization that uses server-managed settings must set it both there and in the managed settings on the computer. Afterward, the entry for the user's computer is grayed out in the environment selector with the tooltip **Disabled by your organization**.